The CopilotKit finance assistant quickstart in anthropics/claude-quickstarts can have agent turns that last minutes, because the agent runs bash and web searches in its workspace while the reply streams over SSE. The server caps each turn at 5 minutes. On serverless platforms, the function's max duration should be raised. A platform that buffers responses or caps requests at a few seconds can host the frontend but not the runtime.